# Decision guide: which way to add a Claude plugin

A plugin adds skills, MCP connectors, and commands and agents to Claude as one unit. The plugins page in claude.ai and the Claude desktop app (claude.ai/customize/plugins) has three ways to add one, and the right choice depends on where the plugin currently lives.

| Where the plugin is | What to use |
|---|---|
| Already listed on the plugins page | Select it, read what it contains, then select **Add** |
| In a Git repository of plugins | **Add > Add marketplace** |
| In a folder or file on your computer | **Add > Upload plugin** |

**Choose a listed plugin** when one meets the need. The listings come from Anthropic's default marketplaces, the directory, and any that your organization provides. Directory plugins appear on Free, Pro, Max, Ultra, Team, and Enterprise plans. On Team and Enterprise, you see the directory only if your organization keeps it.

**Choose a marketplace** when the plugins are kept in a repository. A plugin marketplace is a Git repository containing plugins. Enter its URL, such as `https://github.com/your-org/your-plugins`, or use the `owner/repo` shorthand for GitHub. Its plugins then show up alongside the others on the page.

**Choose an upload** when you hold the plugin yourself. Select **Add** (or **New**), then **Upload plugin**, pick a `.zip` or `.plugin` file, and select **Upload**. A zip of the plugin folder works, and so does a zip of the folder's contents, as long as the archive has one `.claude-plugin/plugin.json`. On Team and Enterprise plans, an Owner controls whether members can add their own plugins.

Trust differs between the routes. The checks Anthropic runs on directory plugins don't extend to marketplace URLs or uploaded files, so use those two routes only with sources you trust.